**Follow-up buttons and constraints on Claude's budget scenario chart**

A budget scenario chart that Claude draws in chat can come with follow-up buttons, such as one to hold fundraising flat and one to show a two-year taper. Redrawing with a constraint holds one category fixed and redistributes the gap, which shows where the pressure really lands. A typed example is: "Rerun Scenario A but hold fundraising at the current dollar amount. Show me where the extra cut goes and rewrite the one-liner."